Once a structure predictor is used to select binder designs, it becomes part of the design objective, and a check the design loop has optimised against adds no evidence. Managing this is the independence principle of binder-gauntlet, Anthropic's skill in the anthropics/life-sciences repository. It prefers predictors, seeds and physics terms that lie outside the objective, and it prescribes three safeguards. The consensus rule (check A4) is stated ahead of the first round. At least one predictor or protocol is kept for the final pass. Dossier topic 1 separates the checks that steered selection from those that remained independent.